File paths, not secret values, are what you configure when a self-hosted Claude Managed Agents server authenticates to its assertion callback, the HTTP service that returns signed assertions under the `oauth_exchange` gateway supplier. A callback that checks bearer tokens needs one path, `token_file`, and the type `bearer_file`. A callback that checks client certificates needs two paths, `cert_file` for the certificate and `key_file` for its private key, and the type `mtls`. All of these keys sit under `inference.credentials.assertion.auth`, where `type` is required.

```yaml
inference:
  credentials:
    assertion:
      auth:
        type: bearer_file
        token_file: /etc/cma/assertion-token
```